A knowledge manager in a legal department reads the instructions for refreshing overseas expansion projects and finds them short. He wonders where the file's structure is defined, what the rules for statuses are, and how one task is known to depend on another.

Those details are kept outside the `expansion-update` skill of the employment-legal plugin in Anthropic's claude-for-legal repository. That skill lists the steps for updating a country's expansion tracker, the file holding the project's items, and points elsewhere for the underlying rules: "Detailed tracker schema, item-status rules, and dependency logic live in the `international-expansion` reference skill — load it before doing substantive work."

So the place for him to look is the `international-expansion` reference skill. The note also sets an order of work: that reference skill is to be loaded before substantive work on a tracker begins.